Teams that want their Claude Design prototypes to match the actual product have two options, and one of them is recommended. That option is to store the product's colors, type and components in a single place in Claude so that Claude can build with them. This stored collection is called a design system. The other option is to request the design from Claude Code inside the project's repository.